For a homeowners' association newsletter tool, a volunteer programmer began writing his own Java wrapper that posts raw web requests to Claude. After adding the official SDK to the project, he wants to drop the wrapper but cannot tell which class is the entry point.

The Claude API Java SDK has two client classes, `AnthropicClient` and `AnthropicOkHttpClient`. Their imports begin with `com.anthropic.client` / `com.anthropic.client.okhttp`, apart from the `com.anthropic.models` packages that hold request and response types. Two wildcard lines bring both classes in:

```java
import com.anthropic.client.*;
import com.anthropic.client.okhttp.*;
```

Once the tool has a `client`, it picks a path. `client.messages()` works with types from `com.anthropic.models.messages`, while `client.beta().messages()` works with `com.anthropic.models.beta.messages`. Drafting newsletter articles without beta features uses the first path, along with that package's `MessageCreateParams` and `Message`.